"Preparation/Handling/Storage/Accountability" is protocol Section 6.3 in the clinical-trial-protocol skill of Anthropic's anthropics/healthcare repository, and its length target is 100 lines. It spans six topics: acquisition, storage requirements, preparation instructions, handling precautions, dispensing and accountability, and expiration and stability. Under acquisition, Claude describes how the intervention is obtained (provided by the sponsor, from a commercial source, or through pharmacy procurement), how it is shipped (temperature controlled, special handling), and the pharmacy procedures for verifying receipt.